**Q: We have old MCP tools with spaces in their names and one that's very long. Is the standardized naming format backwards compatible with those?**

It is not. SEP-986, the Model Context Protocol (MCP) tool name proposal created on 2025-07-16, states plainly that the change is not backwards compatible for existing tools that use disallowed characters, such as spaces, or that exceed the 1–64 character range. To limit disruption, it says existing non-conforming names SHOULD be supported as aliases for at least one major version, accompanied by a deprecation warning. Under that approach your old names keep working for a transition period while the tools carry new, conforming names. Because SEP-986 is Final and excludes later changes, verify against the current MCP specification and changelog.